**Q: How would I set up Claude Code Action to do a security pass on pull requests, and can I watch its progress?**

Start from Security-Focused PR Reviews, a workflow in the Claude Code Action solutions guide intended for deep security analysis of sensitive repositories. It triggers when a pull request is opened or synchronized, meaning that it receives new commits:

```yaml
on:
  pull_request:
    types: [opened, synchronize]

jobs:
  security:
    runs-on: ubuntu-latest
    permissions:
      contents: read
      pull-requests: write
      security-events: write
      id-token: write
```

Of the four permissions, `contents` is read-only and the other three are write. Visual progress tracking is optional. The example leaves `track_progress: true` commented out among the inputs of the `anthropics/claude-code-action@v1` step, so uncomment that line to turn it on.